At 9:04 a new object lands in an aquarium shop's S3 bucket, and the developer of its tank-care chatbot wants to know the earliest time to let customers in. The answer is 9:14.

Her workspace runs Enterprise Frontier Safeguards (beta) on Claude Platform on AWS. She had sent test requests with nothing sensitive in them, and once her bucket selection took effect, objects began appearing in the bucket set under **Sealed Safety Data storage**, the destination for encrypted prompts, responses and model reasoning. They sit under one of two prefixes, `slab/` or `safeguards-data/slab/`. Real traffic waits 10 minutes from the first new object.

That timing works only when no other workspace writes to the bucket. If one already does, fresh objects don't show that her change took effect, and she asks her Anthropic account team before sending real traffic.